Kolin Koehl's advice for teams getting started with Claude Cowork is "Feed it your actual work." The HubSpot Sr. Director of Product Management and GM of Service Hub gave two examples in Anthropic's Q&A: have Cowork run the weekly competitive analysis, and ask it to find pain points in customer interviews that may have been missed. Koehl warned that anyone who uses Cowork only for five-minute chores will never feel the step-change in leverage.